`BetaWorkspaceRateLimit` is the entry type in the `data` array returned by the Claude API's beta List Workspace Rate Limits endpoint (`GET /v1/organizations/workspaces/{workspace_id}/rate_limits`). There is one entry per rate-limit group, with the fields `type` (always `"workspace_rate_limit"`), `group`, `limits`, `models`, `rate_limit_id` and `workspace_id`. The response object also has `next_page`, the pagination cursor. This sample uses placeholder values:

```json
{
  "data": [
    {
      "group": {
        "id": "id",
        "display_name": "display_name",
        "type": "model_group"
      },
      "limits": [
        {
          "org_limit": 0,
          "source": {
            "type": "workspace"
          },
          "type": "type",
          "value": 0
        }
      ],
      "models": [
        "string"
      ],
      "rate_limit_id": "rate_limit_id",
      "type": "workspace_rate_limit",
      "workspace_id": "workspace_id"
    }
  ],
  "next_page": "next_page"
}
```